# Migration guide: beta plugin code on Anthropic Ruby SDK 2.21.0

Plugins and plugin marketplaces gained support outside beta in version 2.21.0 of the Anthropic Ruby SDK (2026-12-14). Callers that stayed on the beta plugins methods were affected too. Work through this list when upgrading.

**Header.** The beta methods and commands stopped sending `ce-plugins-2026-09-01`, because the API no longer needs it.

**Renamed method.** Writing a plugin's installation setting was `set` in beta. It became `update`, in the SDK libraries and in the CLI, matching the name used outside beta.

**Error types.** The errors and details types for six codes dropped their Beta prefix and moved out of the beta namespace, so update references to them:

- `plugin_name_taken`
- `registration_pending`
- `scan_failed`
- `scan_pending`
- `skill_name_taken`
- `unsupported_charset`

**Other types.** Plugin types that had been nested under each use became shared named types. The target of an installation setting lost its `organization_member` variant. Names for the `gitlab` marketplace source, the `cli` component type, and `commit_sha` and `last_sync_read_sha` on marketplaces began following each language's spelling of GitLab, CLI and SHA.

**Scan reasons.** This change gives no warning. `content_scan.reason` turned into an enum with snake_case values in place of kebab-case ones:

```ruby
# Stops matching on 2.21.0, with no error
content_scan.reason.to_s == "credential-exposure"

# Matches the new value
content_scan.reason.to_s == "credential_exposure"
```

Search the codebase for hyphenated reason strings, since no exception will point to them.